**Q: Why does my Claude message thread accept some mid-conversation changes and block others? One got stopped in the SDK and another came back as `thread_fingerprint_mismatch`.**

Two checks apply once a message thread (beta, Claude API) has its first response. The SDK helper refuses a turn that changes `system` or `tools`. The API rejects a change to a fixed field, meaning one that must match the value stored with the thread, and that is the 400 you saw. To make either change, start a new thread from the helper's params, or fork and update the fork before its first turn. For a `system` or `tools` change on a model with preserved thinking, use the params and leave out the thinking blocks.